Renamed files, permission changes and binary files each get their own treatment when the Claude Security plugin for Claude Code summarises a suggested patch. Where the size of a change would go, a binary file shows `(binary)`; a file whose permissions changed has that change stated next to its path; and a renamed file appears in the form `old => new`. These conventions belong to the diffstat, the per-file change summary in the `F<n>.md` note.